**Q: I'm new to the Common Room plugin and saw a file called weekly-brief.md. What is it for?**

That file, `commands/weekly-brief.md`, defines the weekly-brief command of the partner-built Common Room plugin in Anthropic's knowledge-work-plugins GitHub repository. The command generates a weekly prep briefing from two inputs: your calendar and Common Room data. The plugin reaches that data by connecting Claude to Common Room's MCP server. The description line at the top of the file states the purpose:

```
description: Generate a weekly prep briefing from your calendar and Common Room
```

Your calendar supplies the list of external meetings, and Common Room is used for research on the accounts and attendees. Claude is told to compile the results into a single briefing for the week.